`ZOOM_VIDEO_SDK_KEY` and `ZOOM_VIDEO_SDK_SECRET` cover two Zoom products in the Zoom plugin's environment variables hub: the Video SDK and the UI Toolkit. The hub, a reference file of common `.env` keys in the anthropics/knowledge-work-plugins repository, places both values at Zoom Marketplace -> Video SDK app credentials. It lists them in a separate row from `ZOOM_SDK_KEY` / `ZOOM_SDK_SECRET`, which serve the Meeting SDK or SDK-based products.